Halfway through a long refactoring run, a team lead named Dmitri notices the agent editing a part of the codebase that he wanted left alone. He needs it to stop acting now, while he works out what went wrong.

His project uses the Claude Code config from Anthropic's repository anthropics/cwc-long-running-agents, which includes a hook for this case. The script `.claude/hooks/kill-switch.sh` halts every tool call while a file named `./AGENT_STOP` exists.

Dmitri creates a file called `AGENT_STOP` in the project directory. The halt covers every tool call, not one kind alone, and it lasts for as long as the file is there. When he has finished investigating and wants work to resume, he deletes the file. Like the other hooks in the config, this one needs `python3`, and without it the hook silently does nothing.